Buyers of an antiques-appraisal app watch a Claude agent's progress on their phones, often while commuting. When the signal drops in a tunnel, the feed freezes. A tester also worries that the same update could be displayed twice once the phone is back online.

The feed should be built on the event stream that Claude Managed Agents exposes. The stream carries several event types, so the app needs to tell them apart. Three practices come with it. Stream-first ordering puts the stream first in the order of operations. Reconnecting and deduplicating go together: the client reconnects after a drop and filters out events that it has already handled. Steering patterns cover directing the agent's work.

The tunnel problem and the tester's worry both fall under reconnect and dedupe handling.